A procurement agent only occasionally needs a browser, so its developer wants those definitions loaded on demand. He put `defer_loading` at the top of the `browser_toolset_20260801` entry and received an `invalid_request_error`.

On the Claude API, `defer_loading` keeps a tool out of the initial system prompt until tool search surfaces it. For a client toolset, a single entry that declares several member tools, the setting goes on each member inside `configs` and never on the entry. All enabled members must carry the same value, because under tool search the toolset loads and expands as one definition. Mixed values produce the same error.

He sets `"defer_loading": true` for every enabled member. Then he declares a tool search tool, such as `tool_search_tool_bm25_20251119`, in the same request and leaves it non-deferred, since nothing else can surface a fully deferred toolset. `computer_toolset_20260801` follows identical rules.